A solo in-house lawyer has stopped using Slack and asks to get rid of that part of his contracts setup entirely.

The commercial-legal plugin in Anthropic's claude-for-legal repository handles such requests through `/commercial-legal:customize`, which edits the practice profile, the stored record of a team's positions, preferences and integrations. One of the skill's guardrails is "Never delete a section." When a user wants to "remove" something, Claude is told to set it to this value instead:

```
[Not configured]
```

The skill also tells Claude to explain what that setting means for the plugin's behavior. For the lawyer, the entry stays in his profile marked `[Not configured]`, and he is told how the plugin will act with it in that state.